Adding an agent's subject to a rule isn't always the fix when a Claude Tag federated connection fails in a new channel. If the rule never listed exact subjects, or Claude's error says that no identity token was issued or that the connection isn't available in this channel, confirm that the connection applies to that channel, and note whether the channel is shared or has guests. A 401 or 403 that persists although the connection applies points to one more thing to examine: requests from Claude that arrive with no token.